**What should trigger my confirmation of a subagent's tool call so that I don't hit 400 errors?**

Trigger on the tool call event itself. In a Claude Managed Agents (beta) multiagent session, watch the primary stream, `/v1/sessions/{session_id}/events/stream`, and check each call's `evaluated_permission` value when its own event arrives. If the value is `ask`, answer that call with a `user.tool_confirmation`. Avoid driving confirmations from the ID list in a subagent's `session.thread_status_idle` event, because that event can arrive before the calls in its `stop_reason.event_ids`, and confirming a call that hasn't arrived can return a 400. The field is `evaluatedPermission` in Java and PHP, and `EvaluatedPermission` in C# and Go.